# Timeline for the configuration deprecations of Claude Desktop v1.40609.0

Noon Pacific Time on October 7, 2026 was the deadline for every older key name, value and format that Claude Desktop v1.40609.0 (2026-08-27) deprecated; each was accepted up to that moment. Two notices led up to it. An in-app warning started on September 10, 2026, and a final reminder ran during the last 24 hours. Administrators could not suppress the final reminder. They could hide only the earlier warning, using the managed configuration key `disableConfigDeprecationWarnings`.